**One helper that moves, one that stays put**

Two helpers sit under the planner agent of a wedding-planning service. The venue scout changes weekly and should always be current. The seating arranger behaved best at version 4 and should stay there. The developer has been retyping numbers by hand after every change.

The Anthropic Terraform provider handles both cases through the `version` in each `predefined_agents` entry, the list of agents available for delegation or workflows in an `anthropic_beta_agent`'s `multiagent_20261001` settings:

```hcl
predefined_agents = [
  { agent = { id = anthropic_beta_agent.scout.id, version = anthropic_beta_agent.scout.version } },
  { agent = { id = anthropic_beta_agent.seating.id, version = 4 } },
]
```

The first entry references the scout's `version` attribute, so it tracks that agent: an apply that changes the scout updates the list too. The second holds a literal number and remains pinned to version 4, whatever newer versions are published.